**How a shell script tells Claude to keep working**

Priya is reviewing a script before it goes onto her build hosts, and she wants to know how a plain shell file can make Claude continue after it has finished answering.

The script is `stop-hook-nudge.sh`, the reference Stop hook for Claude Code self-hosted runners. Self-hosted environments, which run cloud sessions on your own infrastructure, are in public beta on Team and Enterprise plans. A Stop hook runs when Claude finishes responding, and this one talks to Claude Code through standard streams. It reads the hook's JSON payload from stdin:

```sh
in=$(cat)
```

To nudge Claude, it prints a block decision with a reason to stdout:

```sh
printf '{"decision":"block","reason":"There are uncommitted changes in the repository. Please commit and push these changes to the remote branch."}'
exit 0
```

To let Claude stop, it prints nothing. Both paths exit with status 0, so the stdout content is what differs between them.